"Which requests will my server actually get?" asks Lindiwe, a backend engineer who is letting a Claude 4 model tidy up SQL files for her analytics team. She needs the exact name to match on and the full list of operations to code before the sprint ends.

She is using Claude's Text Editor Tool, whose schema is built into Claude while the implementation is hers to write. For Claude 4 and later models the version is `text_editor_20250728`. With that version, tool use requests (the messages in which Claude asks for an operation) arrive under the tool name `str_replace_based_edit_tool`.

Her implementation needs to handle all four commands: `view`, `str_replace`, `create` and `insert`. These details belong to that version only. With `text_editor_20250124`, for earlier Claude models, the tool name is `str_replace_editor` and an `undo_edit` command also exists.